**Qlane: browser testing from a Claude conversation**

Qlane is a connector listed in the Claude marketplace. It runs an application and tests it in a real browser, and its tagline states the division of labor it has in mind: "AI writes your code. Qlane runs the app and tests it."

According to its marketplace listing, the work begins in a conversation. A user sets up testing for a repository, the place where a project's code is kept, and checks that the app starts.

Three kinds of testing work follow. The first turns a diff, meaning a set of changes to the code, into a test plan. The second starts a test run. The third starts a QA baseline, where QA stands for quality assurance. A baseline is the option in which Qlane explores the app and writes its test cases.

Runs have two triggers. One is a pull request, a proposal to merge code changes into a repository. The other is a direct request, which the user can make at any time.

After a run, the user reads what it found. The listing describes three things that come with every failed case: an account of what went wrong, the steps needed to repeat the failure, and the evidence for it.

Taken in order, the listing's description covers setup, a startup check, planning, running and reading results, with the app exercised in a real browser during testing.